A regional library consortium hires a contractor to get staff logins working for its interlibrary-loan tool. On the first morning he has only a read-only copy of the configuration and an ordinary member account, so he writes a list of requests.

The tool is an MCP server that Claude Enterprise reaches through an MCP tunnel. Setting up OAuth sign-in through that tunnel takes three things:

- **A running tunnel**, set up with Helm or Docker Compose, that already has a route to the MCP server and a configuration he is able to edit.
- **An Owner or Primary Owner**, who adds the MCP server's connector.
- **The metadata of the authorization server** (the identity provider), usually found at `/.well-known/oauth-authorization-server` or `/.well-known/openid-configuration`.

He asks for edit access, the name of an Owner who can add the connector, and a copy of the metadata.